The head of a cell biology group spots a derived number in a results file that looks far too high, and nobody can say which raw reading produced it. She asks her data engineer whether adding links from computed results back to their inputs is worth the effort.

The instrument-data-to-allotrope skill in the Bio-Research plugin (anthropics/knowledge-work-plugins) answers in its field classification guide. In the Allotrope Simple Model (ASM), each calculated value points to its inputs through a `data-source-aggregate-document`, and the guide gives three reasons for doing so.

Debugging is the one that fits her problem: the link lets someone trace an unexpected result back to its origin. Audits are another, because the link proves that a value came from specific raw data. The third is reprocessing: if an algorithm changes, the links show which inputs need to be re-analyzed.